**I've run staff trainings for years, and someone always asks where the ideas come from. Who developed the framework behind the pK-12 AI trainer course?**

Two professors did. The Claude Academy course AI Fluency for pK-12 Train the Trainer is based on the AI Fluency Framework, developed by Prof. Rick Dakan of Ringling College of Art and Design and Prof. Joseph Feller of University College Cork. Their credit is for the underlying framework. The course itself, which prepares educators to facilitate an AI fluency session for colleagues, is copyright 2026 Anthropic and the American Federation of Teachers.